To learn which angles and ad creative a competitor has running, a marketer can draw on public ad libraries, which hold brands' live ads. Pulling those live ads for any brand is a capability claimed in the Claude marketplace listing of the Adspirer Ads & Performance Marketing Agent plugin, under the label "Competitor ads research."